`CwdChanged`, `FileChanged` and `WorktreeCreate` hooks in the TypeScript Agent SDK each return path data in `hookSpecificOutput`. The first two accept `watchPaths`, an optional array of strings. `WorktreeCreate` is stricter: its `hookSpecificOutput` has to contain `worktreePath`, a single string, in addition to `hookEventName`.

```typescript
const changed: SyncHookJSONOutput = {
  hookSpecificOutput: { hookEventName: "CwdChanged", watchPaths: ["..."] },
};
const created: SyncHookJSONOutput = {
  hookSpecificOutput: { hookEventName: "WorktreeCreate", worktreePath: "..." },
};
```